**Semgrep plugin: day-to-day use**

The Semgrep plugin for Claude Code works automatically once it has been set up. Two things then happen without user action: security scans run in the background on every code change, and Claude receives secure coding guidance with each prompt. No additional commands are needed for day-to-day use. The condition is that setup comes first, which means running this command after installation:

```
/semgrep-plugin:setup_semgrep_plugin
```